The local session endpoints of Anthropic's Compliance API return transcripts for more than Cowork and Claude Code. They also cover Claude Science sessions, along with Claude for Microsoft 365 sessions in four applications: Excel, PowerPoint, Word, and Outlook. Anthropic's claude.com changelog describes this added coverage as in beta for Enterprise organizations. It therefore has a different status from Cowork and Claude Code session coverage, which is generally available.